After redeploying her company's Claude Code runners, Sunniva, a DevOps engineer at a shipping broker, wants evidence that they now go through the middleman server she installed and aren't sitting idle.

That server is Claude Code's self-hosted Agent Proxy (public beta), and the runner's `/healthz` response holds the evidence. From her own shell, Sunniva checks that `last_poll_at` in that response shows a time. For a runner that started with direct API access closed, a time shows that it polls through the proxy.

Two conditions apply. The check is for runners that register through the proxy, so it isn't needed for a runner that registers directly. An on-demand runner has to be checked while its session runs. The check also fails if the runner keeps logging `Poll failed` with a connection error that doesn't name the proxy.